If you tried a Claude plugin on a real task and it didn't help, you can take it off your account in three steps. First, open the plugin from the list of plugins you've added in claude.ai or the Claude desktop app. Second, open the plugin's menu. Third, select **Remove**. This doesn't work for a required plugin, meaning one that a Team or Enterprise organization has installed for members as always on.